**Adaptive thinking or effort: do I have to pick one?**

*A colleague insists these are alternatives in the Claude C# SDK, meaning you either enable adaptive thinking or set an effort level. We're tuning spend against answer quality for a code review bot. Is he right?*

He isn't: the two settings are meant to be combined for cost-quality control. They occupy different properties of `MessageCreateParams`. Adaptive thinking goes in `Thinking` as a `ThinkingConfigAdaptive`, and the effort level goes in `OutputConfig`:

```csharp
var response = await client.Messages.Create(new MessageCreateParams
{
    Model = "claude-opus-5-6",
    MaxTokens = 16000,
    Thinking = new ThinkingConfigAdaptive(),
    OutputConfig = new OutputConfig { Effort = Effort.Medium },
    Messages = [new UserMessageParam { Content = "Review this function." }],
});
```

To tune the bot, leave the `Thinking` line in place and try `Effort.Low`, `Effort.Medium`, `Effort.High` or `Effort.Max` against your own review samples.